**Four rejected shortcuts for the Managed Agents Python tool loop**

A team trimming Anthropic's reference custom tool loop for Claude Managed Agents (beta sessions API, Python 3.11 or later, `anthropic` 2.19.0 or later) considered these edits and declined each one. Custom tools are the tools that the client runs itself.

**Shortcut 1: let tool exceptions propagate.** The reference converts them into a result that the session receives:

```python
is_error = False
try:
    text = await call_tool(call.name, call.input)
except Exception as error:
    text, is_error = f"Tool failed: {error}", True
```

The text travels in a `user.custom_tool_result` with `is_error` True. The content block is built from `text or "(no output)"`, so a silent tool still yields non-empty text.

**Shortcut 2: run anything that is not `deny`.** The reference runs a custom call only on `allow`, and does so unprompted when `evaluated_permission` already has that value. It skips denied and closed calls. For a permission that it does not recognize it executes nothing and raises `RuntimeError(f"Not running {call.id}: its permission is {state}")`.

**Shortcut 3: mark every event ID as seen on arrival.** An ID enters the `seen` set only when `processed_at` is set. Recording a queued event would make the loop skip its processed copy. A queued `user.tool_confirmation` is disregarded altogether because the server can still drop it, while other queued events are handled at once.

**Shortcut 4: list history first and react to each event.** Two faults follow. An event emitted between the list and the stream would be lost, which is why the reference enters `async with await sessions.events.stream(session.id) as stream:` before replaying `sessions.events.list(session.id)`. Updating tasks per historical event would also prompt or run calls that a later event had closed, so the reference updates tasks a single time after the replay.